Match previews, injury roundups and trivia answers for a football fan bot each have their own call to Claude, and each call is followed by the same pasted line that prints how the request went. One new call site forgot it.

Middleware in the Anthropic Rust SDK (in beta) removes the pasting. Middleware is your own code that runs around each request, and logging is a typical use. Build it with `middleware::from_fn`, which takes an async closure that receives the request and `next`. Calling `next.run(request)` passes the request along and returns the response.

```rust
let log = middleware::from_fn(async |request, next| {
    let response = next.run(request).await?;
    println!("{}", response.status());
    Ok(response)
});
let client = ClientBuilder::from_env().middleware(log).build()?;
```

Because it is registered on the client builder with `middleware()`, the closure covers each request that the bot's client makes.